A developer estimating input tokens for a Claude API request may need to account for an extra 244 or 325 tokens that come from neither the prompt nor any command output. The smaller figure, 244, applies when the model is Claude 4.6 or earlier. The larger one, 325, applies from Claude 4.7 onward and to Claude Mythos Preview. Both numbers are the overhead of the bash tool definition, which gives Claude a way to ask the application to run shell commands.